The retired thinking setting, contradictory rules, and a hand-rolled scratchpad are three legacy patterns covered by Anthropic's support-desk prompt-audit evaluation. Each is common in prompts written for Claude Opus 4.8 and Claude Sonnet 4.6, and each was added on its own to a clean system prompt and run over 44 support tickets. All three lowered accuracy on Claude Opus 5. Removing any one of them from its prompt restored 7 to 11 points of accuracy.